Carlos, an indie developer on the Pro plan, began sending Claude batches of tasks that run side by side from one ongoing conversation. He notices his plan being used up sooner than when he worked in one session at a time.

That is expected. He is using Claude Code Projects, in public beta on Pro, Max, Ultra, Team, and Enterprise plans, where Claude starts a thread (a separate working session) for each task. A project uses your plan faster than a single session does.

Carlos can weigh this when deciding where work goes. A project is worth creating when a goal outlasts one session and keeps producing tasks, such as a large migration. For one task that fits in a session, like fixing a flaky test, he should start a cloud session himself.